Marisol is keeping pace with her commercial bar course but keeps missing Evidence questions. She wants extra practice on that subject without a second calendar competing with the first.

Supplement mode in the study-plan skill of the Law Student plugin (Anthropic's claude-for-legal repository) fits her case. The prep course remains her primary curriculum, and the skill neither rebuilds its calendar nor duplicates its coverage. Her daily schedule is lighter and adds only three things: extra MBE drilling on weak subjects, targeted essay practice, and flashcard loops on topics she is missing. Since the arrangement depends on the course doing the main work, the skill adds an entry to the plan's `confidence_flags` block: "Supplement mode — this plan assumes you're on track with [prep course] for primary coverage. If you fall behind on the prep course, tell me and we'll re-plan."